**Q: I call `$.ui.open` in my Claude Code mod and thought I'd pass the content right there. Where does the drawing happen?**

Drawing happens in a separate `ui.render` handler filtered with `{ component: 'Pane' }`:

```javascript
on('ui.render', { component: 'Pane' }, async ($, e, next) => {
  if (e.requestId !== 'gallery') return next(e)
  const { Box, Text, Button, Input, Select, Link, Markdown, Code, Raster, Svg } = $.ui.resolve(e)
  return Text({ children: ['Plain text'] })
})
```

The first line compares `e.requestId` with the `id` you gave `$.ui.open`, here `'gallery'`, and passes any other pane on with `next(e)`. Next, `$.ui.resolve(e)` supplies the elements. Finally, the handler returns the element to draw, which in this case puts `Plain text` in the pane.